Priya, a data engineer at a research lab, asked for an agent session's attached files in batches of 100. She received the first hundred and then tried adding an offset number to reach the rest.

List Session Resources, the beta Managed Agents endpoint of the Claude API, pages with a cursor. A response carries a `next_page` field, and she passes that string back as the optional `page` query parameter on the following request. The cursor is opaque, so she copies it unchanged.

```bash
curl "https://api.anthropic.com/v1/sessions/$SESSION_ID/resources?limit=100&page=page_MjAyNS0wNS0xNFQwMDowMDowMFo=" \
    -H 'anthropic-version: 2026-10-21' \
    -H 'anthropic-beta: managed-agents-2026-04-01' \
    -H "Authorization: Bearer $ANTHROPIC_API_KEY"
```

Her loop repeats this with each new cursor and stops when `next_page` is null, which means that no more results remain.